Most of a Claude Messages payload stays the same between the Microsoft Foundry example and the Google Cloud (Google managed) example for `claude-opus-5-5`. Each sets a token limit with `max_tokens`, passes the conversation in `messages`, disables streaming with `"stream": false`, supplies `system` as text blocks like `{"text": "Today's date is 2024-06-01.", "type": "text"}`, requests `"thinking": {"type": "adaptive"}` and lists tool definitions in a `tools` array.